A Swift or C++ developer who asks Claude for help calling the Claude API receives cURL/raw HTTP examples, and a Rust developer gets the same. A PHP or Ruby developer is served differently, with material on the Messages API SDK, the beta tool runner and the Claude Managed Agents beta. Java, Go, C#, TypeScript and Python get those three areas too. cURL gets Messages API and Managed Agents (beta) material with no tool runner. This is the language support of the `claude-api` Agent Skill.